Tool outputs travel back to the Claude API as a user turn. A Go agent built on the Anthropic Go SDK sends the history, appends the assistant's reply through `message.ToParam()`, executes each `anthropic.ToolUseBlock` and adds all the results in one `anthropic.NewUserMessage(toolResults...)` call. It repeats until a response produces no results. This cycle is the tool-calling loop.

```go
for {
	message, err := client.Messages.New(context.TODO(), anthropic.MessageNewParams{
		Model:     anthropic.ModelClaudeOpus5_6,
		MaxTokens: 1024,
		Messages:  messages,
		Tools:     tools,
	})
	if err != nil {
		panic(err)
	}
	messages = append(messages, message.ToParam())

	// your function, returns []anthropic.ContentBlockParamUnion
	toolResults := runToolUses(message)
	if len(toolResults) == 0 {
		break
	}
	messages = append(messages, anthropic.NewUserMessage(toolResults...))
}
```